**Channel memory in Claude Tag**

Channel memory is where Claude Tag (Claude in Slack) keeps what it should carry into later threads of a channel. Claude decides for itself what is worth saving there, so something you mention in passing may not be kept. An explicit request makes an instruction stick, for example:

```
remember for this channel: always post reports as a table
```

Afterward, ask Claude what it remembers about the channel to verify that the instruction was saved.